**I figured a short "write me a campaign brief" was best, with the slides requested separately later. Am I doing it wrong in Claude Cowork?**

Two changes will help. First, name the sections up front: objective, audience, message, channels, timeline, and metrics. With that list, Claude follows your team's template, and reviewers don't have to remap a generic outline. Second, ask for both deliverables at once. Adding "build a short deck from the brief" to the same prompt produces the kickoff deck in the same pass as the brief, so the document and the slides tell exactly the same story.